# IronFlock Connector for Claude: Tool Names Compared with Capabilities

The IronFlock connector in the Claude marketplace is described in two ways: as a list of capabilities in plain language and as a list of tool names. The table sorts the tool names by subject.

| Subject | Listed tools |
|---|---|
| Apps | `create_app`, `edit_app`, `delete_app`, `check_app_status`, `get_app_details`, `get_app_logs`, `get_app_repository` |
| Releases and builds | `create_release`, `edit_release`, `cancel_release`, `delete_release`, `get_build` |
| Appliances | `get_appliance_health`, `get_appliance_logs` |
| Alarms and transforms | `create_alarm`, `delete_alarm`, `delete_transform` |
| Data | `execute_sql` |
| Cost | `estimate_project_cost` |
| Dashboards, boards and charts | `get_dashboard_details`, `get_dashboard_image`, `ask_board_builder`, `describe_chart_types` |
| Documentation | `docs_search` |

## Running applications

IronFlock says that users can deploy, update and manage applications across distributed edge devices. The app and release tools share that subject. The two groups overlap in their verbs, since both have a create, an edit and a delete tool, while `cancel_release` appears among the release tools. IronFlock also lists monitoring device health, troubleshooting applications and analyzing system logs, and the names `get_appliance_health`, `get_appliance_logs` and `get_app_logs` refer to health and logs.

## Configuration and planning

A further set of capabilities covers configuring alarms and automated data transformations, which is the subject named by `create_alarm`, `delete_alarm` and `delete_transform`. Users can also discover industrial IoT (Internet of Things) applications and estimate what a deployment would cost, a task echoed in the name `estimate_project_cost`. One more listed capability is interacting with connected machines through application-specific tools.